**`created_at`, `mime_type` and `size_bytes` for generated files**

`created_at`, `mime_type` and `size_bytes` are returned by the Claude Compliance API endpoint `GET /v1/compliance/apps/chats/generated-files/{claude_gen_file_id}` for a file that the assistant created via tool use. `created_at` is the file creation timestamp, a string in date-time format such as "2019-12-27T18:11:19.117Z". `mime_type` is a string giving the MIME type of the stored file. `size_bytes` is a number, the stored file's size in bytes. All three are provided when available and can be null.